**Q: I've worked with a few Claude plugins and like to check the tool list first. What does Moneytree expose?**

The Moneytree plugin in the Claude marketplace provides eight tools, and every name begins with `list-`:

- `list-accounts`
- `list-balances`
- `list-categories`
- `list-institutions`
- `list-investments`
- `list-transactions`
- `list-unusual-transactions`
- `list-utilities-insights`

Two of the eight have transactions in their names, `list-transactions` and `list-unusual-transactions`. The other six names refer to accounts, balances, categories, institutions, investments and utilities insights. Moneytree's marketplace listing presents the plugin as a way to bring your finances into one place and explore them by asking Claude.